Switching a conversation away from Claude Fable 5.2 and back again calls for no trimming of history, so send all of it on each request. Thinking blocks that are unreadable to the model handling the turn get removed by the Claude API, are not billed, and cause no failure. To see which blocks were removed, add the beta header `thinking-binding-controls-2026-08-01` and read `input_transformations` in the response, spelled `InputTransformations` in C# and Go and `inputTransformations` in Java and PHP.